# Briefing for reviewers of Claude Code plugins

Anthropic's plugin-dev plugin contains a plugin-structure skill whose best practices can serve as review criteria. The points below are that skill's recommendations on the manifest, organization and naming, followed by its note on timing.

**Manifest.** `plugin.json` should stay lean. Custom paths are for cases that need them, standard layouts should rely on auto-discovery (Claude Code's automatic loading of components from default locations), and inline configuration suits simple cases only.

**Organization.** Related components belong together, so test-related commands, agents and skills form one group. The `scripts/` directory should have subdirectories for different purposes.

**Documentation.** README files are recommended at three levels. The one at the plugin root explains overall purpose and usage, those in component directories give specific guidance, and those in script directories cover usage and requirements.

**Names.** Three qualities matter:

- Consistency across components means that a command called `test-runner` has a related agent called `test-runner-agent`.
- Clarity means that `code-quality-checker.md` passes, while `utils/`, `misc.md` and `temp.sh` should be avoided.
- Length balances brevity with clarity. Commands run 2-3 words (`review-pr`, `run-ci`), agent names describe a role (`code-reviewer`), and skill names focus on a topic (`error-handling`, `api-design`).

**Checking a fix.** Components register with Claude Code at installation and become usable once the plugin is enabled. A change needs no restart, and it takes effect on the next Claude Code session.